**`external_key_id` validation on Claude Platform on AWS**

Setting `external_key_id` on Claude Platform on AWS validates the customer-managed encryption key (CMEK) against the Workspace at the moment of attachment. A problem in the key policy therefore shows up as an error on the request that attaches the key. This platform has no separate validation value: the organization's own key is checked against the Workspace's `compartment_id`, the identifier of its encryption compartment. If the key policy uses the compartment condition, add that `compartment_id` to it before attaching the key.